**`cache_control` forwarding for Claude Desktop on 3P**

`cache_control` is the field that marks prompt caching breakpoints, and Claude Desktop on 3P (third-party) sessions send these breakpoints with each turn. The LLM gateway must forward the fields or translate them for the upstream provider. If the gateway strips `cache_control`, the provider reprocesses the whole conversation on every turn, at full input-token cost and with higher latency. The same thing happens when the gateway changes the system prompt or the tool list from one request to the next.